`antwork-growth` is a read-only analysis agent in the Antwork plugin for Claude, where it owns the Platform Coverage & Growth dimension of the Antwork audit. Its scope includes which platforms are connected and healthy, missing high-value channels, campaign usage and repurposing.